Fragments of roughly 50 bp (nucleosome-free) and roughly 200 bp (mono-nucleosome) form the nucleosomal periodicity that ATAC-seq fragment sizes should display. Alongside that pattern, a transcription start site (TSS) enrichment score over 6 rates as good, 4-6 as acceptable and under 4 as poor. For the fraction of reads in peaks (FRiP), over 30% is good, 15-30% acceptable and under 15% poor. These criteria come from the bio-research plugin's reference for nf-core/atacseq 2.1.2 in anthropics/knowledge-work-plugins.